Server-side fallback is the Claude Platform feature in which the API itself retries a refused request, such as one declined by the safety classifiers on some models. The retry runs on a fallback model within the same call, and one response comes back. A related billing feature, fallback credit, charges a retry on another model as if the conversation had been on that model from the start. As a result, you do not pay the prompt-cache write twice.